A developer automating auto insurance claims sees one model doing all the lookups and then the final decision, with every step billed at the same rate. The Claude Cookbook cost optimization guide (August 9, 2026) shows a decomposed design on the Claude API that gives each piece to the cheapest model able to handle it.

Five Haiku subagents gather the facts, covering loss details, policy and exclusions, claim history, the fraud record, and the payout. A single Sonnet call then reads their findings against a rule card, a condensed version of the underwriting manual holding what a decider without the document still needs in view. Sonnet outputs a recommended action. The card says when to deny, when to use `refer_to_siu` or `route_to_supervisor`, and otherwise to use `approve_claim`, and it tells the model to take exactly one action through the tools provided.